**How Claude Code verifies a model name during a switch**

A model name that is neither a model alias nor another locally accepted spelling gets tested: Claude Code sends a minimal API request to verify it. When the model's existence can't be confirmed, the switch by name fails, and the failure usually reflects what the API endpoint replied. For the name `claude-opus-9`, Claude Code reports the outcome with its "Model not found" error:

```text
Model 'claude-opus-9' not found
```